# Code review: production variables for a Claude Code self-hosted runner

This change configures the runner, the process that executes Claude Code cloud sessions in a self-hosted environment (public beta on Team and Enterprise plans).

```bash
export SELF_HOSTED_RUNNER_ENVIRONMENT_SECRET=/etc/runner/secret
export SELF_HOSTED_RUNNER_AGENT_PROXY_URL=https://user:pass@proxy.example.com
export SELF_HOSTED_RUNNER_CONFINE_REPO_SETTINGS=warn
export SELF_HOSTED_RUNNER_DEBUG_TOKEN_DIR=/tmp/tokens
claude self-hosted-runner --api-url https://test.example.com
```

**Line 1.** This variable carries the secret value directly, so a path is wrong here. To read from a file, pass `--environment-secret-file /etc/runner/secret`. That file holds the environment secret, or the single-use work-order JWT when the autoscaling orchestrator spawns the runner. Prefer these names over the deprecated `--pool-secret-file` and `SELF_HOSTED_RUNNER_POOL_SECRET`, which work but print a notice to stderr. The exception is a preview-program build older than 2.1.216, which knows only the `pool` names.

**Line 2.** The self-hosted Agent Proxy address must be an `https://` URL without a user name or password. This setting (flag form `--agent-proxy-url`) also can't be used together with `--proxy-authorization-command` or `--proxy-authorization-file`.

**Line 3.** The pull request says it blocks risky repositories, but `warn` is the default and only logs the violation before starting the session. The guard flags committed repository settings that try to grant read or write access outside the session's workspace, set environment variables, or override the operator's sandbox or hooks posture, for example `sandbox.enabled: false` or `disableAllHooks`. Use `enforce` to refuse such sessions. `off` disables the scan.

**Line 4.** Remove it. It writes live tokens to disk for inspection and is for debugging only, never production.

**Line 5.** Drop `--api-url`. The default is `https://api.anthropic.com`, and overriding it is only for testing.

Revised version:

```bash
export SELF_HOSTED_RUNNER_AGENT_PROXY_URL=https://proxy.example.com
export SELF_HOSTED_RUNNER_CONFINE_REPO_SETTINGS=enforce
claude self-hosted-runner --environment-secret-file /etc/runner/secret
```